A change can look good on the tasks an automated search has read and fail to carry over to any others. Anthropic met this case on tau2-bench retail with earlier Claude models: prompt edits fit only the tasks the search had seen, and the confirmation step revealed it. The protection is to set aside tasks that stay unread and to decide adoption on them. Anyone running `/claude-api hillclimb`, the Claude API skill's savings search in Claude Code, needs such a held-out split for the answer to be trustworthy.